Session state at the app level should be managed explicitly in a macOS app built with the Zoom Video SDK. That recommendation is one of two important notes in the macOS Video SDK overview, a platform skill whose stated purposes include integrating session controls with native app architectures. The overview belongs to the Zoom plugin for Claude, which is partner-built and published in the anthropics/knowledge-work-plugins GitHub repository.